**Q: Should I regex Claude's text for function names to spot when it wants one of my tools?**

No text matching is needed, since the Messages API reports client tool calls in structured form. A response whose `stop_reason` is `tool_use` is asking for a client tool, meaning one that your own code runs. The assistant's `content` then includes one or more `tool_use` blocks like this:

```json
{
  "type": "tool_use",
  "id": "toolu_01A09q90qw90lq917835lq9",
  "name": "get_weather",
  "input": { "location": "San Francisco, CA" }
}
```

`id` uniquely identifies that block, `name` tells you which tool to run, and `input` is an object with the arguments. Loop over `content` rather than stopping at the first match, because several such blocks can arrive together.